**Q: Auditing a shared request builder. It adds `budget_tokens` and sampling parameters to every call. Which Claude models object?**

Manual `budget_tokens`, the fixed thinking budget, is removed on Claude Opus 4.7, Claude Opus 4.8 and Claude Sonnet 5, so strip it for all three.

Sampling parameters differ slightly. Opus 4.7 and Opus 4.8 are adaptive-thinking-only and remove sampling parameters altogether. Claude Sonnet 5 rejects non-default sampling values, and on Claude API version `2026-10-21` it rejects any value, even the default. A request is on that version when it sends this header:

```
anthropic-version: 2026-10-21
```

The simplest builder rule for these three models is to send neither `budget_tokens` nor sampling parameters.